**File contents and web pages returned to Claude**

An administrator might expect an Amazon Bedrock guardrail on the Claude apps gateway to screen a file that a tool reads or a web page that it returns. That expectation is unsafe. When Anthropic tested a word filter, it skipped this content both in requests carrying input tags and in requests without them, so setting `input_tagging` (Claude Code v2.1.316 or newer on the gateway server) didn't change the outcome. Such content reaches Claude as tool results.